What should the first draft of a Claude Fable 5.2 request contain so that refusals don't end the exchange? Freshly written code for this model should, by default, go through the Claude API's beta messages call and carry both the beta header `server-side-fallback-2026-07-01` and a parameter naming `claude-opus-4-8` as the model that takes over. That parameter is `fallbacks`, and the feature is server-side refusal fallback. Because fallbacks are opt-in, leaving them out means a refusal from Claude Fable 5.2 is final for that request.